A vice president training new hires at an investment bank wants them to see the whole arc of finding acquirers for a client, from the first question to the final deliverable, in a fixed order.

She can point them to the buyer-list skill in the Investment Banking plugin of Anthropic's anthropics/financial-services repository, which lays the work out as six steps. Step 1 is to understand the target, the company being sold. Step 2 identifies strategic buyers, and Step 3 identifies financial sponsors, the private-equity and other financial buyers. Step 4 prioritizes the list into tiers. Step 5 maps contacts for the Tier 1 buyers. Step 6 produces the output, an Excel workbook and a one-page buyer universe summary. Ranking comes only after both kinds of buyer have been identified, and contact mapping follows the ranking.